**Q: I'm new to the Claude Agent SDK recipes in anthropics/claude-cookbooks. The chief of staff agent has something called budget-impact. What is it, and where does it live?**

It is a custom slash command, meaning a reusable prompt stored as a Markdown file, that belongs to the chief of staff agent example. You will find its definition in the repository at `claude_agent_sdk/chief_of_staff_agent/.claude/commands/budget-impact.md`. The file opens with front matter, a short block of metadata between two `---` lines, which supplies the command's name and description:

```
---
name: budget-impact
description: Analyze the financial impact of a decision on budget, burn rate, and runway
---
```

As the description says, the command analyzes how a decision affects three things: budget, burn rate and runway. The prompt itself follows the front matter in the same file.